# Questions and answers: where Claude Code subagent worktrees start and when they go away

A Claude Code subagent can run in its own git worktree, a working directory with its own files and branch.

**Which branch does the worktree start from?**
It follows the rule used by the `--worktree` flag. The base is the repository's default branch. Setting `worktree.baseRef` to `"head"` changes the base to your current local `HEAD`.

**The subagent finished without changing anything. Does the worktree stay?**
Claude Code checks it with git at that point. If `git status` is clean and there are no new commits, Claude Code can remove the worktree immediately.

**What if it did leave something behind?**
Changed files, untracked files or new commits keep the worktree around until it qualifies for the periodic sweep, which removes subagent and background-session worktrees older than `cleanupPeriodDays`.

**Does that git check apply when my `WorktreeCreate` hook made the worktree?**
No. WorktreeRemove covers worktrees created by that hook.

**Our repository has submodules. Does the sweep consider them?**
On Claude Code v2.1.274 or later it does. The worktree is kept if a checked-out submodule has changed or untracked files, and also if Claude Code is unable to inspect the submodules.

**Can the sweep delete a worktree I made by hand?**
One you created with `git worktree add` outside `.claude/worktrees/` is left in place.

**Does anything else stop the sweep?**
Among other cases, it keeps a worktree when one of the git config errors that block worktree creation applies.